Neither gVisor nor Kata will run on the Kubernetes nodes at a furniture manufacturer, and the developer of a cut-list optimization agent fears that the project ends there. Those two are the sandboxed runtimes that self-hosted Claude Managed Agents uses to keep agents' commands apart from a node's kernel, and Anthropic recommends using one.

For nodes that can run neither, there is another option. The sandboxes, where agents' commands execute, can run as ordinary containers under `runc`, the standard container runtime. The developer needs to weigh a serious cost before choosing it. With `runc`, the kernel of the node is shared with whatever the agent runs. If that kernel has a flaw, an agent could gain control of the node along with every pod on it. The setup also calls for nodes that run sandboxes and nothing else.